Only one container needs the company's root certificate at a wholesale flower market, where the auction-catalog server talks to Claude through a gateway that decrypts everything. The developer wants to know whether his four-line build file must name that container.

It doesn't. For an MCP tunnel in Claude Enterprise, the Dockerfile begins from `ARG IMAGE` and `FROM ${IMAGE}`, so the same file builds `tunnel-gateway` or `tunnel-client`. The verified base image arrives as a build argument. His install uses its own certificates with no setup token, so he runs only this build:

```bash
docker build --platform linux/amd64 --build-arg IMAGE=us-docker.pkg.dev/anthropic-public-registry/images/tunnel-client@<client-digest> \
  -t registry.example.corp/tunnel-client:<chart-version>-1 . &&
  docker push registry.example.corp/tunnel-client:<chart-version>-1
```

He changes `linux/amd64` to the platform of his nodes or host, `<client-digest>` to the digest that he verified, and `registry.example.corp` to his registry. `<chart-version>-1` becomes a new tag for each build.